**Q: I assumed every tool call from a plugin asks the user first, like Claude's own calls can. Is that still true on our third-party deployment?**

Not for calls made by a mod, which is a plugin's own code. In third-party deployments, Claude Desktop v4.23118.1 (2026-11-09) changed tool calls made by a mod, rather than by Claude, so that they never show an approval card. Such a call runs in cases where only the user's approval or Auto mode would have stopped it. That includes connector tools that have no `toolPolicy` entry. A tool set to `ask` behaves differently: when a mod calls it, the call is refused and the user is not prompted.